PROPOSE-DETECTORS.md, in the fraud-detection skill of Anthropic's anthropics/healthcare repository, ends with a rule about who acts on the proposals: "Human reviews and merges. Nothing auto-commits." The detector stubs and adjudicate-time checks that the propose-detectors process lists in `proposed-detectors.md` therefore remain proposals until a person has looked them over and merged them.